**Finding grants and bids worth applying for**

A business looking for grant funding or bids faces three tasks: locating the ones it qualifies for, judging which deserve the effort, and writing the application. Claude handles the search, the recommendation and the draft, with Trello, Docusign, Google Calendar, and either Google Drive or Microsoft 365 as default tools. The skill for this work is `grant-rfp-writer`, in Claude's Small Business plugin (Pro, Max, Ultra, Team or Enterprise plan).